`compliance_settings` is the Admin API path that turns the Compliance API on or off, and `ip_allowlist` is the path that replaces the IP allowlist:

```
POST /v1/organizations/compliance_settings
POST /v1/organizations/ip_allowlist
```

Both affect how a Claude Console organization is protected or monitored, which places them among the sensitive actions. By default they need a short-lived access token with the `org:admin` scope, and an API key is refused.